Where the model of a Claude Managed Agents agent runs on Amazon Bedrock is decided by the start of its identifier. Amazon Bedrock takes an inference profile ID, whose geography prefix, for instance `us.`, `eu.` or `global.`, sets the location. In the example below the prefix is `us.`. Users of the Anthropic Terraform provider write this ID as `id` inside the `model` argument of the `anthropic_beta_bedrock_agent` resource.

```terraform
model = { id = "us.anthropic.claude-sonnet-5-5" }
```